Evaluator-optimizer, the Claude Cookbook agent pattern (December 2024) in which one LLM call generates a response and another evaluates it in a loop, is particularly effective under two conditions. The first is that the task has clear evaluation criteria, meaning standards the evaluator can check a response against. The second is that the task gains value from iterative refinement, meaning repeated rounds of revision are worth doing.